The mid-level work poller is the SDK piece for giving each Claude Managed Agents session on a self-hosted environment its own container. It yields `work` items from the queue to a thin orchestrator, which starts a fresh container per item with environment variables injected. `EnvironmentWorker.run()` can't give this separation, as it polls and executes tools in the same process. In this Python sketch, `start_container` is your own function:

```python
async for work in client.beta.environments.work.poller(
    environment_id=environment_id,
    environment_key=environment_key,
    auto_stop=False,  # the container owns the stop call
):
    if work.data.type != "session":
        continue
    start_container(work)
```